`RSA-HSM` and `RSA` are the `--kty` values for the two RSA key types that Claude's customer-managed encryption keys (CMEK) support in Azure Key Vault, both at 3072 bits or larger. `RSA-HSM` is hardware-protected and needs a Premium vault. `RSA` is software-protected, works in Standard or Premium, and is the only type a Standard vault supports. For every new key, Anthropic strongly recommends a hardware-protected 256-bit AES key instead (`--kty oct-HSM`), which requires Premium.